# What the Zoom Plugin's Flutter Notes Observed, Compared by Material

The Video SDK Flutter skill of the Zoom plugin, a partner-built Claude plugin in Anthropic's knowledge-work-plugins repository, keeps troubleshooting notes on contradictions that turned up in the material it examined. That material was of three kinds: Zoom's docs, a crawled copy of the Flutter reference, and a local package archive. A crawl here means an automated collection of web pages. Each kind showed a different weakness.

| Material | What the notes recorded |
|---|---|
| Zoom docs | Some of them mention package versions and setup patterns that may lag current wrappers. |
| Flutter API reference | It is very large and highly version-sensitive in its helpers, enums and errors. Its crawl finished with one page-level error. |
| Local package archive | The filename indicated `2.4.0`, whereas `pubspec.yaml` and the changelog content referenced `2.3.10`. |

The docs and the reference share a problem of drift across versions, and the notes give both the same remedy: pin tested versions and keep an internal compatibility matrix.

Completeness is a separate concern that applies to the crawled reference. Its location was discovered by following links in the docs, and it was crawled from `sdk/custom/flutter/index.html`. The single page-level error occurred among a very large set of pages. Where a specific symbol cannot be found, the notes suggest a targeted recrawl of the missing pages.

The archive's weakness differs from both of these because it is an internal contradiction. One artifact carried two version numbers, `2.4.0` in its name and `2.3.10` in its metadata and changelog.